Once an agreement has been amended several times, two things get lost: the original wording, and knowledge of which version of a given clause is the one in force. According to the skill file written to address it, that point arrives by the third amendment, when nobody remembers either. The skill in question is amendment-history, part of the commercial-legal plugin for in-house commercial contracts work in Anthropic's claude-for-legal GitHub repository.